A local stdio MCP (Model Context Protocol) server may run fine by hand and still fail in Claude Code. Compare the command you ran with the one Claude Code stored, using `claude mcp get <name>`. On versions before v2.1.285, use `claude mcp list` when the entry has no `type` field, as with some hand-written `.mcp.json` entries, because `get` showed no `Command` line for those. A mismatch between the two commands most likely traces back to `claude mcp add`, where the `--` separator ahead of the server command was omitted. Removing the server and re-adding it with `--` is the fix.